`--google-cloud-base-url` and `--aws-base-url` override the gateway URL that the `ant` CLI uses for Claude Models on Google Cloud (Anthropic managed) and for Claude Platform on AWS respectively. Their environment variable forms are `ANTHROPIC_GOOGLE_CLOUD_BASE_URL` and `ANTHROPIC_AWS_BASE_URL`. The general `--base-url` flag and `ANTHROPIC_BASE_URL` variable are not used on either platform, because `ant` sends Google credentials only to the Google Cloud gateway and AWS credentials only to the AWS gateway.